**Q: My change just adds a dependency, no new endpoints or anything. Would Harness Loop still want a technical design pass before I write it?**

Yes. Adding or altering a dependency is one of the listed triggers for harness-tech-design, the stage 2 skill in Harness Loop by Thinh Le. The skill is used before implementing any change that adds or alters one of the following:

- an interface
- a data shape
- stored state
- a dependency
- behaviour across more than one area

A dependency change therefore qualifies without any of the other four. In the plugin's five-stage process for AI coding agents, this step comes after the conditional UI design stage and before harness-write, which implements slices from the settled technical design. The architect agent owns stage 2.